An app that wants CSRF protection while a Zoom user grants consent adds `state` to the authorize URL, which also maintains state through the flow. An app using PKCE (Proof Key for Code Exchange) adds `code_challenge`, and it can set `code_challenge_method` to `S256` or `plain`; plain applies when no method is given. All three are optional parameters of `https://zoom.us/oauth/authorize` in the authorization code flow, as listed by the Zoom plugin's zoom-oauth skill in anthropics/knowledge-work-plugins.